**Q: If my user settings and the project settings both define sandbox paths in Claude Code, which file wins? And can an admin stop people from adding their own?**

Neither replaces the other. Claude Code merges the sandbox lists across the settings files that the session loads, so entries from both files take part. Locked and excluded sources are the exception to this merge.

Two managed-only locks exist. `allowManagedReadPathsOnly`, a Boolean in `sandbox.filesystem`, limits `allowRead` to entries that come from managed settings. `allowManagedDomainsOnly` limits allowed domains in the same way. Separately, a source you exclude with `--setting-sources` contributes no `filesystem` entries, and Claude Code can ignore some entries in a repository's settings files under certain restrictive settings.